Reading fields off an image, assigning a category to a piece of content, producing a report with a fixed structure and formatting an API response look like unrelated jobs. Extraction from plain text belongs on the same list. In each case a developer wants Claude's answer to follow a specific schema that code can parse. On Claude Platform, the feature meant for these use cases is structured outputs.